Health Connect, Android's centralized platform for health and fitness data, is where Claude on Android reads a user's health data. Claude analyzes it to help the user understand patterns, track progress toward goals and visualize trends with native charts. Claude is not a medical device and cannot provide medical guidance, so users should always consult a licensed professional. The feature is in beta on Pro, Max and Ultra plans only, requires Android 14 or later, and is limited to users in the US.